Before saying yes or no to more usage, a Claude Enterprise admin can check what the member is currently allowed and how much of it is used, without leaving the request. Those live numbers normally accompany a `pending` spend limit increase request in the Spend Limits API. They may be missing if they could not be computed, and they are gone once the request reaches `approved` or `denied`; in each of those cases the value is `null`. The field to read, and to null-check, is `spend_summary`.